Before a launch, a release manager wants to confirm that an agent has been changed since it was first set up, and she wants to know which revision the list is showing her.

The `version` number answers both questions in items returned by the `anthropic_beta_bedrock_agents` data source of the Anthropic Terraform provider (public beta). It starts at 1 and increments when an update changes the agent, so a value above 1 tells her that the agent has been changed.

Its meaning depends on the kind of list. In the list of agents, `version` is the agent's current version. In the list of an agent's versions, each item shows a different version.

```hcl
data "anthropic_beta_bedrock_agents" "agents" {}

output "current_versions" {
  value = { for a in data.anthropic_beta_bedrock_agents.agents.items : a.id => a.version }
}
```

This output maps each agent's `id` to its current version.